`downloadable` is a metadata field on Claude Files API files that shows whether the content can be fetched. It is `true` for files created by skills or by the code execution tool. Files uploaded by a developer cannot be downloaded back, and trying returns a 400 error. Reading the metadata in the Python SDK shows the value before any download attempt:

```python
file = client.files.retrieve_metadata(file_id)
print(file)
```